A reviewer who finds a dated model string in Claude API code can check it quickly, because just one current Claude model has a dated full ID. That model is Claude Haiku 4.5, and the exact string is `claude-haiku-4-5-20251001`. Even there the dated form is the second choice. Anthropic recommends aliases wherever they are available, so the preferred identifier for Claude Haiku 4.5 is `claude-haiku-4-5`.